How can a Python developer confirm that `claude-opus-5-6` asked for several tools at once? Give it a question about two cities along with `get_weather` and `get_time` tools, then count the tool requests in the Claude API response.

```python
def make_tool(name, description, field):
    return {
        "name": name,
        "description": description,
        "input_schema": {
            "type": "object",
            "properties": {field: {"type": "string"}},
            "required": [field],
        },
    }

client = Anthropic()
tools = [
    make_tool("get_weather", "Get the current weather in a given location", "location"),
    make_tool("get_time", "Get the current time in a given timezone", "timezone"),
]
messages = [
    {"role": "user", "content": "What's the weather in SF and NYC, and what time is it there?"}
]
response = client.messages.create(
    model="claude-opus-5-6", max_tokens=1024, messages=messages, tools=tools
)
tool_uses = [block for block in response.content if block.type == "tool_use"]
if len(tool_uses) > 1:
    print("Parallel tool calls detected")
```

When `len(tool_uses) > 1` is true, the response shows parallel tool use.